**Troubleshooting: getting started with the Claude Agent SDK demos**

These entries cover the `anthropics/claude-agent-sdk-demos` repository, whose demos are for local development only, not for production or use at scale.

**"I don't have Bun installed."** Bun is the listed runtime, but Node.js 18+ is accepted as an alternative. If you use Node.js, confirm that it is version 18 or later.

**"I have no API key."** The demos require an Anthropic API key. Get one at console.anthropic.com.

**"I cloned the repository and can't find how to start a demo."** Setup instructions live in each demo's own directory. Enter the folder, then follow the README there:

```bash
git clone https://github.com/anthropics/claude-agent-sdk-demos.git
cd claude-agent-sdk-demos
cd email-agent
```

**"The email demo seems unfinished."** The Email Agent is an in-development IMAP email assistant (IMAP is a protocol for accessing email). Its abilities are displaying your inbox, performing agentic search to find emails, and providing AI-powered email assistance.

**"I wanted the spreadsheet example."** From the root of the repository, run `cd excel-demo`. The Excel Demo shows how to work with spreadsheets and Excel files using Claude.

**"What are the terms for this code?"** The demos are sample code for demonstration purposes, released under the MIT license and provided as-is. Issues with a demo go to GitHub Issues, and API questions go to Anthropic Support at support.anthropic.com.